**Setting a session budget before I let dynamic workflows loose in Claude Managed Agents. I want a five-dollar cap, so the amount is "5", correct? And is it really needed?**

The amount is expressed in cents, so five dollars is "500". An amount of "5" would mean five cents.

A budget does belong on any session whose agent has dynamic workflows on. A workflow run is the server's background execution of a program that runs many agents in phases, and each of those agents consumes tokens, which adds to the session's cost. Remember that the beta `multiagent_20261001` type enables workflows by default, so the advice applies even if you never wrote the setting. To rule out runs completely, set `workflows: {"type": "disabled"}` in the agent's `multiagent` block.